The Capabilities and Limitations framework and the 4D Framework are presented by Claude Academy as two halves of one system. The first describes four properties of AI, and the second sets out the 4D competencies, which are the human side of AI use. The link runs from the machine to the person: the four properties explain what the 4D competencies are responding to.